Delete Workspace Member, a beta organization endpoint of the Claude API, can be called from a shell with curl. The command puts the workspace ID and the user ID in the URL, selects the method with `-X DELETE`, and sends a version header and an authorization header. The shell variables `WORKSPACE_ID`, `USER_ID` and `ANTHROPIC_API_KEY` supply the values.

```bash
curl https://api.anthropic.com/v1/organizations/workspaces/$WORKSPACE_ID/members/$USER_ID \
    -X DELETE \
    -H 'anthropic-version: 2026-10-21' \
    -H "Authorization: Bearer $ANTHROPIC_API_KEY"
```